**Q: Steps to move my context from another AI into Claude?**

There are two steps in Anthropic's memory import process for Claude:

1. Take the prompt that Anthropic provides, copy it, and paste it into a chat with the AI provider you have been using. Any AI provider works for this step.
2. Copy the results of that chat and paste them into Claude's memory settings.

Once the results are pasted in, Claude updates its memory and the import is done. Note the direction of each paste: the prompt goes to the other provider, and the output of that chat goes to Claude. Anthropic lays out both steps at claude.com/import-memory.